An identifier beginning with `slws_` denotes a connected Slack workspace in the Anthropic Terraform provider, and it differs from Slack's own workspace identifier, which starts with `T`. When the workspace is named as the level behind the environment, guest policy or instructions setting, the `slws_` value is held in the read-only string `slack_workspace_id`. It is the only field of `slack_workspace`, nested under `sources.environment_id`, `sources.guest_policy` and `sources.instructions` in the `anthropic_beta_claude_tag_slack_workspace` data source.

```
slack_workspace
  slack_workspace_id   (String, read-only, starts with slws_)
```